**Q: Stuck on a Claude Code build older than v2.1.265. SSE-only MCP server, needs an API key header. Command?**

Name the transport explicitly with `--transport sse`, and send the key with `--header`:

```bash
# Basic syntax
claude mcp add --transport sse <name> <url>

# With an authentication header
claude mcp add --transport sse private-api https://api.company.com/sse \
  --header "X-API-Key: your-key-here"
```

Versions before v2.1.265 lack the automatic switch from HTTP to SSE (Server-Sent Events), which is why the flag is needed there. The same form also works on later versions when you want to connect over SSE directly. Bear in mind that the SSE transport is deprecated, and an HTTP server is the better choice where one is available.